Right now, a coffee roastery's quality dashboard asks Claude for a script that summarizes batch scores, and a barista-turned-developer pastes that script into a terminal by hand. She wants the numbers to come back already computed.

The code execution tool on the Claude API lets Claude run Bash commands and edit files in a sandboxed container. One entry in the `tools` list enables it, and no `anthropic-beta` header is required. With the Python SDK:

```python
import anthropic

client = anthropic.Anthropic()

response = client.messages.create(
    model="claude-opus-5-6",
    max_tokens=4096,
    messages=[
        {
            "role": "user",
            "content": "Use the code execution tool to calculate the mean and standard deviation of [1, 2, 3, 4, 5, 6, 7, 8, 9, 10]",
        }
    ],
    tools=[{"type": "code_execution_20250825", "name": "code_execution"}],
)

print(response.to_json())
```

The `type` picks the tool version and the `name` is `code_execution`. Version `code_execution_20250825` covers Bash and file operations and behaves the same way on every supported model.